The outreach-composer skill in Anthropic's Small Business plugin builds a voice profile from evidence when none has been saved. It names one source as best by a wide margin: 15 to 30 of the owner's own sent messages to customers and prospects, pulled from Gmail or Microsoft 365. Before pulling them, Claude is told to confirm that the mailbox belongs to the owner, following `../../shared/tenant-scope.md`, because another tenant's sent mail would teach the wrong voice.